The sole administrator at a small design agency needs to retire one unused identity provider from the agency's Claude API organization and doesn't want to write a program for a single request. A curl call to the beta Archive Federation Issuer endpoint does it. A federation issuer is a registered external OIDC identity provider, and archiving one takes an empty POST with a bearer token:

```bash
curl https://api.anthropic.com/v1/organizations/federation_issuers/$FEDERATION_ISSUER_ID/archive \
    -X POST \
    -H 'Content-Length: 0' \
    -H 'anthropic-version: 2026-10-21' \
    -H "Authorization: Bearer $ANTHROPIC_API_KEY"
```

Despite the variable's name, the bearer value must be an OAuth access token with the `org:admin` scope, from `ant auth login --scope org:admin` or a workload identity federation rule. An Admin API key is not accepted. She sets `$FEDERATION_ISSUER_ID` to the issuer's ID before running it.